**`.claude/settings.json` and hook placement**

`.claude/settings.json` is where Claude Code hook configurations go, according to the hooks reference of the claude-automation-recommender skill in the claude-code-setup plugin. Hooks are commands that run automatically in response to Claude Code events. The skill shows the layout like this:

```
.claude/
└── settings.json  ← Hook configurations here
```

If the `.claude/` directory doesn't exist, the skill tells Claude to recommend creating it. The skill is read-only: it analyzes a project but doesn't modify files.